`is_error` set to `true` is how a client cancels an allowed custom tool call in Claude Managed Agents (beta). It goes in the tool result, together with a text in `content` that gives the reason. This matters after a `user.interrupt`, when a dynamic workflow run's thread might still be waiting on the client for a tool call. Every such call needs an answer. A call that is asking for confirmation is cancelled differently, by denying it.